When a bot built on the Zoom Meeting SDK for Linux gets no audio while running in Docker, the Zoom plugin's `meeting-sdk/linux` skill names a missing PulseAudio config as the cause. Raw audio depends on PulseAudio and a config file even in a headless environment. The fix in the skill's table of common issues is to create `~/.config/zoomus.conf`, which holds these two lines.

```
[General]
system.audio.type=default
```